Six spoken languages can be picked in the Zoom plugin's React `LiveTranscription` sample for the Zoom Video SDK for Web: English, Spanish, French, German, Chinese and Japanese. Each appears as an option in a `<select>`, with a member of the `LiveTranscriptionLanguage` enum as its value. Choosing one casts `e.target.value as LiveTranscriptionLanguage`, stores the result in component state, and calls `await transcriptionClient.setSpeakingLanguage(language)`. Those steps make up the function `handleLanguageChange`. The excerpt shows two of the six language options.

```typescript
<select value={speakingLanguage} onChange={handleLanguageChange}>
  <option value="">Select Language</option>
  <option value={LiveTranscriptionLanguage.English}>English</option>
  <option value={LiveTranscriptionLanguage.Japanese}>Japanese</option>
</select>
```